**What gets compared when thinking blocks are sent back**

When an application returns Claude's earlier thinking blocks in a new request, Claude Platform looks at what precedes each block: `system`, `tools`, and all the messages ahead of it. Together, those items are called the block's prefix. The comparison applies to each such request sent to a model with preserved thinking, a group that includes Claude Fable 5.2 and Claude Haiku 5.5. Its name is the prefix check.